**Placeholder tool lines in a system-prompt example**

*I copied an example into my Claude Fable 5.1 system prompt that shows how to summarize search results. It has the line below. Leave as is?*

```text
[web_search: Harbor Bridge closure Riverton Ledger]
```

Change it to use the name of your own tool. The goal is for Claude Fable 5.1 to read such a line as templated tool output, and not as literal text that it should write in its reply. If the tool you define in your Claude API request is called `news_lookup`, for instance, the line becomes:

```text
[news_lookup: Harbor Bridge closure Riverton Ledger]
```

Make the same substitution on every `[web_search: ...]` line that the example contains.